**Q: We're putting together onboarding for new hires who'll write prompts for recent Claude models. Can Anthropic's GitHub tutorial be our single source of truth?**

It works for teaching the basics, but it shouldn't have the final word. The tutorial at https://github.com/anthropics/prompt-eng-interactive-tutorial teaches prompt engineering fundamentals through plenty of examples. However, it was written for Claude 3 models. Where it differs from Anthropic's "Prompting best practices" page, the best practices page is the one to follow. That page is the living reference for Claude prompting techniques, and it includes model-specific tuning guidance for Claude's latest models. In your onboarding material, link both and tell new hires which one takes priority when they disagree.